**Am I right that, under the NIH/FDA template used by Anthropic's clinical-trial-protocol skill, either the participant or the lead investigator can end someone's participation?**

Yes, both routes are recognized. Section 7 of the template, on study intervention discontinuation and participant discontinuation/withdrawal, says that participants may withdraw voluntarily from the study or that the principal investigator (PI) may discontinue a participant. The same section expects the protocol to name the adverse events that would trigger an exit. Specifically, it should state which adverse events would result in discontinuing the study intervention, and which would result in participant discontinuation/withdrawal. The template is a suggested format for Phase 2 and 3 trials.